Having a first-pass review already waiting when new contracts arrive is possible in Claude Cowork. For example, every weekday at 9am Claude can look in `Contracts/Intake` for new files, run the team's customized `/review` skill from the Commercial Legal plugin on each, and save the clause table and redlined draft in a subfolder named after the counterparty. The feature behind this is a scheduled task, created by asking Claude for one or through **Scheduled** in the sidebar.